**Q: I uploaded the skill myself, so shouldn't I be able to unblock it when Claude's security scan stops it?**

Uploading it doesn't give you that right. On Claude Enterprise plans, a skill blocked by skill and plugin scanning can be overridden by its uploader only if that person is an Owner, a Primary Owner, or holds a role with the **Libraries** permission set to "Can manage." Someone with that permission can select "Allow anyway" on a skill or plugin that was blocked or warned about, where the option is shown. It appears in **Organization settings > Plugins & skills** or in the **Customize** tab. Selecting "Revoke" undoes the decision later. Allow a version only after reviewing it and trusting its source.